`oee` on the claude-for-manufacturing pulse day record is the site-level OEE (overall equipment effectiveness) for the day, a number from 0 to 1 or null. Its components are `availability`, `performance` and `quality`, the last also 0–1 or null. `availability` may exceed 1 on unscheduled overtime and is never clamped. Null is not 0, and a missing component is never 1.0: a component that could not be computed is null, and `oee` is then null too.

```yaml
oee: 0.712
availability: 0.874
performance: 0.833
quality: 0.978
```